**One of my MCP tools can return a very long list of records. What does Anthropic's mcp-builder skill say to do about that in Python?**

Its Code Quality checklist has two items for this case. The Python MCP guide in the mcp-builder skill asks that pagination be properly implemented where applicable, and that filtering options be provided for potentially large result sets. A tool listing many records falls under both: it should return results in pages and let the caller narrow them down. Each item carries a condition, so a tool that returns one small object isn't the target. The guide's advice on avoiding duplication also applies, because it lists pagination and filtering among the common operations that should be shared between tools instead of rewritten.